**Hi all, I bumped our Claude Fable 5.2 report writer from `low` to `medium` effort and can't see much difference. Am I imagining that?**

**Answer:** Anthropic saw something similar on DeepResearch Bench II, a rubric-graded research benchmark, with pre-release Fable 5.2 on November 3, 2026. On the 44 tasks that every setting answered and the judge fully graded, `low` scored 54.5% at $1.50 USD per task and `medium` scored 55.0% at $2.20 USD. The task-by-task difference, taken before rounding, was 0.6 points with a 95% interval of -0.6 to 1.8, which includes zero.

The measurable step was `high`: 3.3 points over `low` (1.7 to 4.9), at 3.2 times the cost of `low`.